**Data minimization strategy of the clinical-trial-protocol skill**

The data minimization strategy of the clinical-trial-protocol skill (Anthropic's anthropics/healthcare repository) has each step summarize aggressively. A step keeps the top results (5-10 at most), key facts and IDs such as NCT numbers and endpoint types, and a concise rationale of 2-3 sentences. It discards raw query results from the MCP server used for research, which are not needed after analysis. Lower-ranked search results are dropped too, as is full FDA guidance text, of which only excerpts and citations are kept.